**Shipping a plugin to people who have neither git nor an account**

To reach Claude Code users who lack `git` and have no account on a git host, publish the plugin as a zip on an HTTPS server they can reach. Guard against the file being altered by adding a `sha256` pin to the marketplace entry, which causes Claude Code to reject any download that differs. The entry source type for this arrangement is `archive`.